For a live typing effect in a Go command-line chat, each fragment of Claude's reply is printed as soon as its stream event arrives. The Anthropic Go SDK asks two questions of every event: is it a content block delta, and is the delta text?

```go
for stream.Next() {
	event := stream.Current()
	switch eventVariant := event.AsAny().(type) {
	case anthropic.ContentBlockDeltaEvent:
		switch deltaVariant := eventVariant.Delta.AsAny().(type) {
		case anthropic.TextDelta:
			print(deltaVariant.Text)
		}
	}
}
```

When both cases match, the fragment from the Claude API sits in the `Text` field of an `anthropic.TextDelta`.